Tomás, a contractor setting up a client's infrastructure, is about to write a block that lists agent memory and wants to know what he has to fill in before it will run.

Nothing is required. In the Anthropic Terraform provider (public beta), the `anthropic_beta_memory_stores` data source, which lists memory stores, has five arguments, and all of them are optional: `betas`, `created_at_gte`, `created_at_lte`, `include_archived` and `max_items`. An empty block is therefore a complete configuration:

```hcl
data "anthropic_beta_memory_stores" "all" {}
```

Tomás adds arguments only to change the defaults. `created_at_gte` and `created_at_lte` narrow the list by creation time, `include_archived` brings in archived stores, `max_items` limits how many are fetched, and `betas` adds values to the `anthropic-beta` header.

```hcl
data "anthropic_beta_memory_stores" "some" {
  include_archived = true
  max_items        = 20
}
```